cURL's `--aws-sigv4` and `-u` options, along with the `x-amz-security-token` header, are parts of AWS request signing. When a direct HTTP request to the `bedrock-mantle` endpoint of Claude in Amazon Bedrock authenticates with a bearer token (an Amazon Bedrock API key), leave these parts out. They are examples, and any other request-signing part is omitted as well. The token travels in a header option such as this one:

```bash
-H "x-api-key: <token>"
```

`Authorization: Bearer <token>` is the other accepted header form.